An inventory-forecasting service calls the Claude API every night and charges the requests to each retailer's own Claude organization. The job works right after a retailer approves the link, but the access token lasts at most an hour, and the token response contained nothing to renew it with.

The missing piece is the `offline_access` scope in Claude Platform OAuth (beta). It gives the app a refresh token, a credential that the app trades for a new access token. On a billing connection, the token endpoint returns the `refresh_token` field only when the customer approved `offline_access`.

A billing connection is one created with the `billing:attribution` scope, and on such a connection `offline_access` may be sent only together with that scope. The service therefore sets `scope` in its authorization request to:

```text
billing:attribution offline_access
```

After the retailer approves that request, the code exchange returns `refresh_token`.